**I never touch the text inside thinking blocks. Can I still fail validation on Claude Fable 5.2?**

Yes. Leaving the blocks' text alone isn't enough. Claude Fable 5.2 is a model with preserved thinking, so the Claude API runs a prefix check on requests that send thinking blocks back, and that check concerns the content around each block. It fails when `system`, `tools`, or any earlier message differs from what it was when Claude produced the block. A second kind of failure involves the blocks' sequence: omitting a thinking block that sat between other thinking blocks fails the check, and so does moving such a block. Review your code for prompt edits, tool edits, history edits, and filtering or reordering of blocks.